**Q: Is the one-hour cache lifetime still a beta thing in the Anthropic Python SDK? And I heard there's some automatic caching option too. When did that appear?**

The one-hour option became generally available in 2025. Version 0.64.0 of the Anthropic Python SDK, released on 2025-08-13, made the 1 hour TTL (time to live) cache control generally available.

Automatic caching is a later, separate addition. Its other name is top-level cache control, and the Python SDK added it in version 0.83.0 on 2026-02-19. Versions 0.64.0 through 0.82.0 have the generally available 1 hour TTL but predate top-level cache control, so 0.83.0 is the first release with both.